**The `Some(&...)` form in an `error_code()` check (Claude API Rust SDK)**

`error_code()` on an API error in the Claude API Rust SDK is compared against an optional reference, which shapes how the check is written. The `ErrorCode` value is borrowed with `&` and then wrapped in `Some`. For the code that signals an enforced spend limit, the full expression is:

```rust
error.error_code() == Some(&anthropic::error::ErrorCode::EnforcedSpendLimitReached)
```

In this expression, `error` is the API error found inside the `CallError::Api` variant. The enum lives in the `anthropic::error` module.